Inference hooks, the beta feature that holds Claude prompts for an allow or deny verdict from an organization's AI security server, apply across three Anthropic products: claude.ai, Cowork, and Claude Code. In each of them, a governed prompt waits for the server's answer. Anthropic listed these three when it announced the beta for Enterprise organizations on August 5, 2026.